**Q: Sometimes while debugging I get a result that just can't be true, like code I know exists not turning up in a search. Does Anthropic's On-Call Kit have any advice for that?**

It does, in an example GOTCHA, the one-line entry type that the kit's `lessons.md` template (anthropics/oncall-kit) uses for tool or environment surprises. The rule reads: "When evidence says something impossible, suspect the measuring instrument first."

The illustration is made up and dated 2026-06-08. A team's code-search tool silently treats files containing multibyte UTF-8 as binary and returns no matches, which costs an hour spent chasing phantom "reverted" code. In that example the measuring instrument was the search tool, and the empty result came from how it handled those files.